**A colleague told me that Vercel AI Gateway needs a separate key for each model and adds its own fee on top. True?**

Your colleague is mistaken on both counts, according to Vercel's listing on the Claude Marketplace. The listing says Vercel AI Gateway gives you one API key, and that single key provides access to hundreds of models. Fable, Opus, and Sonnet are the three that it names among them. On cost, the listing states that there are no extra fees. It also says the gateway comes with automatic failover. Vercel presents AI Gateway as one of its primitives that can be plugged in to Claude, together with Vercel Sandbox.